**I already cache my system prompt with breakpoints. What do I add so the advisor side gets caching too?**

Add the `caching` parameter to the advisor tool definition. In this Messages API beta, the advisor model reads the executor model's transcript on each call, and prompt caching of the advisor's own transcript across calls in a conversation stays off until you enable it, because `caching` defaults to `null`. The value is an object with `type` set to `"ephemeral"` and a `ttl` of `"5m"` or `"1h"`:

```json
{
  "type": "advisor_20260301",
  "name": "advisor",
  "model": "claude-opus-4-8",
  "caching": {"type": "ephemeral", "ttl": "5m"}
}
```

It resembles `cache_control` on content blocks but marks no position. The object works purely as an on/off switch, and the server decides where the cache boundaries fall.